Ines lists failing test files in a narrow Claude Code pane. She wrote her own function to chop long paths, and she wants the failures in red.

The `Text` element handles both. It draws a styled string on every surface where mods draw. In her JavaScript `ui.render` hook:

```javascript
const { Text } = $.ui.resolve(e)
return Text({
  color: 'red',
  bold: true,
  wrap: 'truncate-middle',
  children: ['src/billing/invoices/totals.test.js'],
})
```

A `color` is a theme key or a color such as `'red'`. `Text` also takes `dimColor`, `italic`, and `maxLines`. Values for `wrap` include `'wrap'`, `'truncate'`, `'truncate-start'`, `'truncate-middle'`, `'truncate-end'`, and `'clip'`.

Versions matter if teammates run older builds. `maxLines` and `'clip'` require Claude Code v2.1.326 or later. The props `size`, `weight`, `mono`, and `tabular` require v2.1.299 or later, and a tree using one of them doesn't draw on an earlier release.